Raw responses and streaming responses share the same pair of classes starting with v1 of the Anthropic Python SDK. A sync client yields `APIResponse`, and an async client yields `AsyncAPIResponse`. That pairing already applied to `.with_streaming_response`. The upgrade from 0.x extended it to the accessor that used to give both clients a `LegacyAPIResponse`, namely `.with_raw_response`.